**Viator app for Claude: which tools?**

It provides two, and its listing in the Claude marketplace names them `search_experiences` and `get_experience_details`. Those are the only entries under the listing's Tools heading. For context, Viator is an app for discovering and booking things to do, with the tagline "Book travel experiences around the world". It searches Viator's catalog of tours, attractions and experiences in natural language, and results can be narrowed by destination, dates, price range and categories. Viator also says that each result focuses on practical details, so that experiences can be compared without jumping between pages or tabs.